**Routing a query to a document agent**

With one ReAct agent per document, something has to pick the agent for an incoming question. The Claude Cookbook's multi-document agents notebook (March 2, 2024) solves this in Python by indexing the agent-linked `IndexNode` objects themselves rather than document text. It passes the list of nodes to LlamaIndex as `VectorStoreIndex(objects=objects)`, stores the result in `vector_index`, and calls `vector_index.as_query_engine(similarity_top_k=1, verbose=True)`. The query engine returned by that call is the recipe's top-level retriever.